The `research-start` skill in Anthropic's legal-clinic plugin suggests search terms for Westlaw or whatever tool the clinic uses. Its Westlaw example for a habitability question is:

```
"warranty of habitability" /s heat! & [State]
```

For CourtListener it gives:

```
implied warranty of habitability AND (heat OR heater) AND [State]
```

Both are starting queries, which the student refines according to what comes back.